Running the main Claude Code thread under a particular agent's system prompt, tool restrictions and model became possible on December 4, 2025. Claude Code 2.0.59 offered two controls for it. The standing choice went in a setting named `agent`. A user who wanted a different agent for one session could override that setting from the command line with the `--agent` CLI flag, whose override applied to the current session.